**We gave our model a friendly name at the LLM gateway, `prod-opus`. Does Claude Code know what that model can do?**

Not from that name alone. When the installed Claude Code version meets a model ID it doesn't recognize, such as the gateway alias `prod-opus`, it falls back on default assumptions in three places: adaptive reasoning, the effort parameter, and the context window. That continues until a later Claude Code version recognizes the ID or you map it yourself. Because recognition depends on the version, these assumptions can shift during an upgrade without any error appearing. To map it, route Anthropic model IDs at the gateway or add a `modelOverrides` entry from the Anthropic model ID to your alias. Cloud provider connections can instead declare a pinned model's capabilities.